Halfway through provisioning a virtual machine with a window manager, the developer of a recipe aggregator notices that every step of the job happens in a web tab: open a cooking site, search for a dish, read the ingredient list.

The machine was meant for the computer use tool on Claude Platform, which controls a desktop through screenshots, mouse and keyboard. For a task that stays inside webpages, the browser use tool is the closer fit. Its member tools, the individual actions that Claude can call, read the page and act on the page itself, and it doesn't need a full desktop environment.

The recipe aggregator can therefore drop the desktop build and use the browser use tool. The computer use toolset, `computer_toolset_20260801`, suits work that leaves the browser, such as entering those ingredients into an installed kitchen inventory program.